# Vision in Claude Opus 4.5 and Claude Opus 4.6

Compared with previous Claude models, Claude Opus 4.5 and Claude Opus 4.6 have improved vision capabilities. They do better at image processing and at data extraction, and the gain is most noticeable when several images are in context together.

The same improvement carries over to computer use, the setting in which Claude works from screenshots of a software interface. There, Claude Opus 4.5 and Claude Opus 4.6 interpret screenshots and UI elements more reliably than earlier models did.

Video can be handled with these two models as well. The method is to break the video up into frames and have the model analyze those frames. A recording of a product demo, for instance, becomes a set of still images that Claude examines.

Performance can be raised further by letting Claude look more closely. Give Claude a crop tool, which cuts out a chosen region of an image, or an agent skill that lets it do the same. Testing has shown consistent uplift on image evaluations when Claude can "zoom" in on the regions that matter for the task. Anthropic publishes a recipe for the crop tool at https://platform.claude.com/cookbook/multimodal-crop-tool.

| Need | Approach |
| --- | --- |
| Extract data from several images | Use Claude Opus 4.5 or Claude Opus 4.6, whose gains are strongest with multiple images in context |
| Read screenshots and UI elements | Use either model for computer use |
| Analyze a video | Split it into frames for either model |
| Improve image results further | Provide a crop tool or agent skill |